**`toolPolicy` and hooks**

The `toolPolicy` of a `managedMcpServers` entry, which sets tool approval for an org-pushed MCP server in Claude Desktop on 3P (third-party), can interfere with hooks. Hooks may need a tool set to "Always allow". A value of `blocked` can stop a hook, and in SSH sessions any setting other than `allow` by exact tool name can do so. Stopping the hook does not stop the action it guards, which can still run.